**If a move to a newer Claude model goes wrong and the docs don't explain why, am I on my own?**

You aren't. Developers who encounter any issues while migrating to a newer Claude model can contact support. That applies whichever model you are moving to, such as Claude Sonnet 5.6, Claude Haiku 5.5 or Claude Fable 5.2. The Claude Platform documentation also offers several self-serve resources for a migration: the migration guide for your target model, the API overview for detailed specifications, the Models overview for performance comparisons, and the Claude Platform release notes for API updates. When none of those accounts for the problem you're seeing, support is the route to help.